Once an orchestrator starts a fresh container for a self-hosted Claude Managed Agents session, something inside it has to act as the worker for that session. If no memory stores are attached, the container's entrypoint can be the CLI command `ant beta:worker run` or the SDK worker. With memory stores attached, only one choice remains, and the entrypoint has to call the SDK worker as `EnvironmentWorker(...).handle_item()`, shown here in its Python spelling.